Could a coding score reflect remembered training material? Models can reproduce parts of a public benchmark's tasks, and Anthropic's cost-optimization guide for Claude Platform describes a check for this recall on one benchmark, in which a model judge found strong signs of it on some problems. That benchmark is Scale AI's SWE-bench Pro, from the 2025 paper "SWE-Bench Pro: Can AI Agents Solve Long-Horizon Software Engineering Tasks?"